"Confirm Event/State Handling" is step 4 of the Video SDK Linux 5-Minute Preflight Runbook in the Zoom plugin, part of Anthropic's knowledge-work-plugins repository. It gives three instructions for a Zoom Video SDK app on Linux. Participant state should be keyed by user/session IDs. Subscribe/unsubscribe transitions should be reconciled for video, audio and share streams. Reconnect events and device-change events should be treated as first-class state transitions.